Katrin runs Claude Code in a throwaway WSL distribution on a German-language Windows install. She exported the variable that should let deletes of her working directory pass without approval, yet every such removal in the session still prompts.

On Windows and in WSL, `CLAUDE_CODE_EVEN_MORE_DANGEROUSLY_SKIP_PERMISSIONS` depends on getting an answer from the Windows registry, even where WSL doesn't use the registry for settings. That query can fail for an entire session in three situations: in a container on a WSL2 kernel, in WSL when Windows isn't in English, and in WSL when interop is off.

Disabled interop is fixed by turning it on. In Katrin's case, or in such a container, she runs those removals herself. The variable requires Claude Code v2.1.311 or later and `bypassPermissions` mode, and because `rm -rf ~` can run unasked, it belongs only in isolated environments she can afford to lose.